**Fields of the compaction response in the Anthropic Ruby SDK**

The compaction response is the summary message that the Ruby SDK's beta tool runner receives after `#compact_before_next_turn`, under the `compact-2026-09-04` beta. Its `stop_reason` is `:compaction`, and the summary is in `message.content.first.content`. The top-level `usage.input_tokens` and `usage.output_tokens` are both 0; what the compaction cost is reported in `usage.iterations`.

```ruby
runner.each_message do |message|
  puts message.content.first.content if message.stop_reason == :compaction
end
```